A network engineer at a logistics company, Hana, maintains a data warehouse that accepts connections only from approved sources. The analytics team wants to ask Claude for numbers from Slack, and they have asked her what has to be opened up on her side.

The analysts are using Claude Tag, which is Claude working in a team's Slack channels on Team and Enterprise plans. Claude Tag has network requirements that specify what an organization's services must allowlist so that Claude can reach them. Hana takes the entries from the Claude Tag "Network requirements" page and applies them to the warehouse's allowlist.

The connection itself is added with **Add** on the **Claude's connectors** tab at `claude.ai/admin-settings/claude-tag`. To test it, an analyst starts a new thread, asks `@Claude what can you access from this channel?`, and then asks for a row count from one table.